# Five mistaken assumptions about restoring a self-hosted Claude Managed Agents database

**"A paused agent stays paused."** A pause survives only if it came before the backup. The restore undoes every later pause, forced stop, archive and delete. An administrator, working from a terminal, repeats them while sandboxes are kept from starting.

**"Scaling the dispatchers to 0 stops all sandboxes."** On Kubernetes, scaling each `cma-dispatcher` Deployment to 0 stops what starts sandboxes, but pods keep running. Stop each suspect sandbox separately. The Docker Compose counterpart is stopping the `sandbox` service. On both platforms, your workers and the applications that call the server also have to be stopped before the restore.

**"Interrupting a session is the way to make it archivable."** After the restore, sessions that ended after the backup need archiving, and deleted sessions need deleting again. A session that is `running` refuses both requests, and one that is `idle` with a queued message can refuse the archive. An interrupt leaves the agent able to answer a queued message again. Pause the agent, wait for `paused`, and try again.

**"Applications can return once sandboxes are up."** Test first. Start a session with an agent that isn't paused, and start your applications only if it can run a command. If you paused scheduled deployments, ask their creators to unpause the ones that they still want. Deployments that use the Files API should list the files whose contents are gone with `cma-server files audit`.

**"Everything written after the backup is gone."** The database whose name ends in `_upgraded` still holds what clients wrote after the backup. Drop it once you no longer need that data.